**Sending a prompt to an agent and reading its messages in TypeScript**

Giving an agent a prompt and processing what comes back takes one call and one loop. The call accepts the prompt together with configuration options, and its result is not a single response but an async iterable, a sequence of messages consumed with `for await`:

```typescript
import { query } from '@anthropic-ai/claude-agent-sdk';

const q = query({ prompt: 'Your prompt here', options: { /* configuration */ } });

for await (const message of q) {
  // Process messages
}
```

The Claude Agent SDK function that provides this behavior in TypeScript is `query()`.